`claude-mythos-5-2` identifies Claude Mythos 5.2 on the Claude API. Access goes to organizations verified through Anthropic's verification programs, such as the Cyber Verification Program. Its capabilities match those of Claude Fable 5.2, whose ID is `claude-fable-5-2` and which all customers on the Claude API can use. Claude Fable 5.2 is intended for demanding reasoning and long-horizon agentic work.